**How do I hold a Claude task to a wall-clock limit?**

For seconds, the hard limit is a task timeout, enforced by your application code. It is a stop, so the Claude model never sees it. The matching signal is the elapsed time shown to the model, which it can read and pace itself to, although nothing forces it to finish. Pair the two in a Claude API agent loop: the clock gives the model a chance to answer in time, and the timeout ends the task if it doesn't. Append the elapsed time after the newest user message without rewriting earlier content, so the cached prefix still matches.